**Chat SDK quickstart for Claude Managed Agents**

The Chat SDK quickstart is a runnable application that puts a research analyst in a browser chat built with Vercel's Chat SDK. It runs on Claude Managed Agents (beta). Each conversation is one persistent session, meaning a running agent instance that holds the transcript. The session streams its reply, and a live feed shows the tool calls at the same time. The code is in the `anthropics/claude-quickstarts` GitHub repository under `managed-agents/chat-sdk`.